The `org:admin` access token used for Enterprise Frontier Safeguards (EFS, beta) customer-owned storage requests is short-lived. It authenticates the Admin API calls that register, check, and attach an Amazon S3 bucket in your own cloud account. When one of those calls comes back with a 401 error, the fix is to get a new token. The same advice holds whether the request was sent with cURL, with the `ant` CLI, or through an Anthropic SDK such as Python, TypeScript, C#, or Go.